**Get Per-User Token Usage (Legacy)**

Get Per-User Token Usage is a GET endpoint in the beta organization Analytics API on the Claude platform. It returns token usage per user across a date range, and it is marked Legacy.

```
GET /v1/organizations/analytics/user_usage_report
```

The path differs from `usage_report` by the `user_` prefix. That other endpoint, Get Token Usage Over Time, reports token usage over time, while this one reports it for each user.